**Briefing: What the Math Teacher Plan Must Contain**

Anthropic's `k12-lesson-differentiation` skill turns an existing lesson into tiered versions. For math, `references/math.md` tells Claude what the teacher-facing differentiation plan must look like.

**One plan for all levels.** Under rule R1, the deliverables are a single cohesive teacher plan and three student-only worksheets. Teacher notes and student problems are never blended into three per-level documents, a hybrid pattern identified as a specific failure mode.

**Curriculum language.** If the teacher uses Illustrative Mathematics (IM), the plan adopts IM discourse language and structures. Claude checks for this first, and evidence includes an uploaded IM teacher guide, a name such as "IM 360", IM unit or lesson references, or terms such as cool-down, MLRs and "Stronger and Clearer Each Time". A confirmed lesson stays IM-confirmed throughout.

**A disclaimer footer when needed.** With the Learning Commons Knowledge Graph connected, standards grounding follows the Math section of `references/learning-commons-kg.md`. When the graph is not connected, Claude proceeds from best knowledge and the plan carries a disclaimer footer.

**A specific "Grounded in prerequisite" line.** This line must reflect how the prerequisite was found: by Knowledge Graph lookup, by Common Core (CCSS) proxy, or by concept-level description. It cannot be left blank or generic, since a concept can always be described even when no standard code is available.

**Restraint with Common Core codes.** When a CCSS standard serves as a proxy for a non-CCSS framework such as TEKS in Texas, the main body describes concepts in plain language. The CCSS code goes in a single footnote at the bottom, so that a Texas teacher does not see CCSS codes in prominent positions.